**Q: "Unapproved permissions requested" — is that Claude talking or Slack? I approved the Claude app ages ago, so I didn't expect to see it while setting up Claude Tag.**

It comes from Slack and is not a Claude reply. You can meet it in either of two places. The first is the consent screen that follows **Add to Slack**, where it can appear even for a workspace admin who approved the Claude app before, as you did. The second applies to workspaces that require admin approval for apps: there it shows as the pending status on the Claude entry under **Settings & administration** → **Manage apps** → **App requests**. In both places, Slack is waiting for a fresh approval of permissions that the app has added since your earlier approval.